Across recent versions, the Zoom Meeting SDK for macOS has gained AI Companion and smart-summary-related surfaces, and its controller interfaces and `globals*` API reference pages grow frequently. Those two patterns are what the partner-built Zoom plugin for Claude, published in anthropics/knowledge-work-plugins, flags as worth monitoring. The plugin calls them drift signals and lists them in its macOS Reference Map file.